# Reference card: finding your place in Claude Code

Three levels of navigation gained new controls in the Claude Code releases of May 11 and May 13, 2026: within a conversation, among VS Code tabs, and across sessions.

**Within a conversation.** Claude Code 2.1.139 (May 11, 2026) added these keys to transcript view:

| Key | Action |
|---|---|
| `?` | Show keyboard shortcuts |
| `{` and `}` | Jump between user prompts |
| `v` | Toggle the shortcut panel |

Mouse users received the `/scroll-speed` command in the same release. It tuned the mouse wheel scroll speed and offered a live preview.

**Among VS Code tabs.** Also in 2.1.139, the VS Code extension let you press Cmd/Ctrl+Shift+T to reopen the most recently closed session tab. The shortcut was configurable through `claudeCode.enableReopenClosedSessionShortcut`.

**Across sessions.** The `claude agents` command opens agent view, introduced as a Research Preview in 2.1.139 as a single list of every Claude Code session. For someone interested in only one project, version 2.1.141 (May 13, 2026) added the `--cwd` flag to scope the session list to a directory:

```bash
claude agents --cwd ~/work/billing
```

Here `~/work/billing` is an example path, and the general form is `claude agents --cwd <path>`.